Save the event ID whenever a Claude Managed Agents tool call pauses for approval, because that is how your answer points back to the call. The triggering event may be `agent.tool_use`, `agent.mcp_tool_use` or `agent.custom_tool_use`, and its ID has the form `sevt_...`. That value, never a `toolu_` ID, goes into the `tool_use_id` field of the `user.tool_confirmation` event that your client sends.

```json
{ "type": "user.tool_confirmation", "tool_use_id": "sevt_def456", "result": "deny" }
```